**I count new sessions using `session.status_run_started`, and my numbers are way too high. What am I missing?**

That event is not a once-per-session signal. With Claude Managed Agents webhooks (beta), `session.status_run_started` triggers at every transition of the session's status to `running`. A session that goes idle, receives a message and resumes work sends it again, which inflates a counter built on it. On the session's event stream, the matching event is named `session.status_running`.

A related webhook, `session.status_rescheduled`, may also show up in your logs. It reports that a transient error occurred and that the session is retrying automatically.